# Textbook passage: enclosure and injection in Ruby traces of the Claude API

An OpenTelemetry trace groups related spans, each span recording one operation. When a Ruby application that already produces traces starts calling the Claude API, the API's spans need a connection to the application's spans. Two techniques supply it, and the way the request is sent determines which one applies.

## Enclosure, for calls through the Anthropic Ruby SDK

Enclosure relies on the position of the code. The application opens a span and makes the SDK call within that span's block, using its own OpenTelemetry tracer:

```ruby
tracer.in_span("summarize_issues") do
  # call client.beta.sessions.events.send_ here
end
```

Read from the inside out, the API span is contained by the SDK span, and the SDK span is contained by `summarize_issues`, the span that the application named.

The call suggested in the comment sends a session event. In Ruby that method is `client.beta.sessions.events.send_`, found in the client's `beta` namespace. The trailing underscore is part of the method's name and has to be typed.

## Injection, for requests sent without the SDK

A program that talks to the Claude API over raw HTTP, or through some other client, uses the second technique. It takes the trace context of the active span, which identifies that span and its trace, and writes it into the headers of the outgoing request:

```ruby
OpenTelemetry::Trace::Propagation::TraceContext.text_map_propagator.inject(headers)
```

Here `headers` holds the headers that will travel with the request.

| How the request is sent | Technique |
|---|---|
| Anthropic Ruby SDK | Call it inside an application span |
| Raw HTTP or another client | Inject the active span's trace context into the headers |